**`anthropic_beta_vault_credential` (Terraform data source)**

`anthropic_beta_vault_credential` is a data source in the Anthropic Terraform provider that reads a credential stored in a vault. Sensitive fields of the credential are never returned in responses. The provider manages an Anthropic organization and Claude Managed Agents resources as code, and its only official source address is `anthropics/anthropic`. It is in public beta, so breaking changes may require updates to a configuration.

```hcl
source = "anthropics/anthropic"
```